**Create a Dream (Claude API beta)**

Create a Dream is a Claude API beta endpoint that starts an asynchronous job. The job draws on past sessions and produces a reorganized version of a memory store. What the request returns is the dream, which the caller polls to get the result.

```
POST /v1/dreams
```